# Worked example: checking a checkout page with Claude Code and Claude in Chrome

Dana, a developer on a Max plan, has a Figma mock of a checkout page and wants the finished page to match it. She uses Claude Code together with Claude in Chrome, the extension that lets Claude read, click and navigate websites.

**Eligibility.** Max qualifies, because Claude in Chrome comes with paid plans: Pro, Max, Ultra, Team and Enterprise. On those plans it is offered in Claude Code, in Claude Cowork and in the Chrome side panel, and a task can be launched from any of the three. Her choice of model is open too, since the extension is available on all public Claude models.

**Preparation.** Dana reads "Use Claude in Chrome safely" first. Claude will be interacting with websites directly on her behalf, and the extension stays risky even with Anthropic's safety classifiers in place.

**Build.** In her terminal she has Claude Code write the page. She then deploys it to a URL Claude can reach, which the browser steps depend on.

**Test and verify.** Through the extension, Claude opens the deployed page in Chrome. Dana asks it to compare the result with the Figma mock, a job called design verification, and to try the order form.

**Debug.** The submit button does nothing. Claude can read console errors, network requests and DOM state directly, so Dana asks it to inspect those and find the cause. She fixes the code in Claude Code, redeploys, and has Claude check the page again.

This loop is the build-test-verify workflow. Besides design verification, it is particularly suited to live debugging and automated testing.